Prompt injection is a technique in which an attacker inserts malicious text in an attempt to override or manipulate an AI assistant's instructions. Claude Code includes several safeguards against it. One is the permission system, which requires explicit approval for sensitive operations in Manual mode, the permission mode that starts read-only. These protections significantly reduce risk, but no system is completely immune to all attacks.